**The gateway path: `gateway_url` and `gateway_token`**

The gateway path of the Claude Office add-in connects the add-in to an organization's own LLM gateway, such as LiteLLM or Portkey, and it involves no provisioning. The claude-for-msft-365-install setup wizard captures two values: the gateway's base URL as `gateway_url` and its token as `gateway_token`. If the token varies per user, it belongs in per-user config instead of the manifest.